**Q: I've done plenty of migrations. What does the Zoom plugin's SDK upgrade doc mean by "compatibility guards"?**

The term covers three measures in step six of the SDK Upgrade Workflow, a reference in the partner-built Zoom plugin of the anthropics/knowledge-work-plugins repository. First, calls that have been renamed or deprecated are wrapped behind adapters. Second, temporary compatibility mappings are kept for payload changes. Third, feature flags are added for behavior toggles when needed.

Two of these carry qualifiers: the payload mappings are described as temporary, and the feature flags are conditional on need. In the workflow's order, the guards are applied after the required actions for each upgrade hop (one stage of the upgrade) have been extracted and before that hop is validated.